The Chargebee plugin for Claude has four tools in its `invoice_lookup` group:

```
invoice_lookup-retrieve_invoice_tool
invoice_lookup-list_invoices_by_customer_tool
invoice_lookup-list_invoices_tool
invoice_lookup-list_invoices_by_subscription_tool
```

One is named for retrieving an invoice and three for listing invoices. Among the three listing tools, one lists by customer, one lists by subscription, and one carries no qualifier in its name.